An active trader spots a chart that loads wrongly on his desktop trading workspace. On other platforms he has sent reports into an email inbox and never heard back, so he wonders whether reporting it is worth the effort.

If he uses etoro Edge, he can report the bug from inside the platform. Edge is etoro's customisable desktop workspace for active traders, launched in July 2026, which combines market monitoring, research, trading and portfolio management. Anthropic's etoro case study says most fixes for bugs reported this way land within a day. Edge also closes the loop: once a fix goes live, it asks the trader whether the fix worked. According to the case study, nearly all traders answer yes. etoro says AI wrote all of Edge's code, with engineers overseeing every change.